A bank's developer-tools group maintains services in several languages and has been hand-writing HTTP calls to manage Claude in Slack. A new hire asks whether Anthropic's SDKs already cover these calls, and where.

They do. The Claude Tag API, which manages Claude Tag in Slack, is in beta and available to Claude Enterprise organizations only. Its endpoints sit under the SDK client's beta organization namespace, at `client.beta.organization.claude_tag`. These languages spell the path differently:

| Language | Path |
| --- | --- |
| TypeScript | `client.beta.organization.claudeTag` |
| C#, Go | `client.Beta.Organization.ClaudeTag` |
| Java | `client.beta().organization().claudeTag()` |
| PHP | `$client->beta->organization->claudeTag` |
| Rust | `client.beta().organization().claude_tag()` |

The group's Go service would therefore use `client.Beta.Organization.ClaudeTag`, and its TypeScript admin panel `client.beta.organization.claudeTag`. Moving to the SDK also removes some hand-written code, since the SDK sends the `anthropic-version` and `anthropic-beta` headers itself.